**Our gateway sits in front of an MCP server. If it rejects bad headers, must it produce a JSON-RPC error too?**

It doesn't have to. In the Model Context Protocol (MCP) Streamable HTTP transport, revision 2026-07-28, an intermediary, meaning a component between the client and the MCP server such as your gateway, MUST return an appropriate HTTP error status for a header validation failure. `400 Bad Request` is the example given. The intermediary is not required to return a JSON-RPC error response.

The MCP server has the stricter duty. When the server rejects a request for header validation failure, it MUST use `400 Bad Request` and MUST include a JSON-RPC error with code `-32020` (`HeaderMismatch`). For your gateway, only the HTTP error status is mandatory.